**Three Opus, three Sonnet, one Haiku**

Claude Opus 4.8, 5 and 5.5, Claude Sonnet 5, 5.5 and 5.6, and Claude Haiku 5.5 are the only choices on the platform with the narrowest support for summarizing a conversation while it runs. An app built around Sonnet 4.6, Opus 4.6, Opus 4.7, Opus 5.6, or any Fable or Mythos model has no listed match there. The platform is Microsoft Foundry (hosted on Azure), and these seven models make up its list for background compaction, a Messages API beta under `compact-2026-09-04`.